**New prompt text that a resumed conversation ignores**

Viktor, a platform engineer, resumes yesterday's Claude Code conversation and passes different text with `--append-system-prompt`. The new instructions don't seem to apply.

This is the default behavior. A resumed conversation keeps the system prompt it started with, so its history still sits behind the same prompt. That matters for prompt caching, where the API reuses only the exactly matching start of a request. The same holds after a Claude Code upgrade, which would otherwise change the system prompt.

The changed prompt takes effect once the conversation is compacted or in a new conversation. Viktor can run `/compact`, after which Claude Code switches to the current prompt and the next request rebuilds the system prompt layer's cache once, or he can start fresh. There are also cases involving system prompt flags where Claude Code rebuilds the prompt on every request instead.